**The Artifacts tab, and editing and sharing artifacts**

The Artifacts tab in Claude's sidebar is where users find their artifacts again. Artifacts are work products made in a conversation and opened beside the chat. A user can ask Claude to change any of them, and a design, deck, doc, sheet, board or dashboard can also be edited directly. Artifacts can be shared with a team. On an Enterprise plan, an organization Owner chooses which artifact kinds are turned on.